**Briefing: iQuota Hotels in the Claude marketplace**

iQuota Hotels is a plugin for finding and booking places to stay. iQuota makes it, and the Claude marketplace on claude.com lists it with an "Add to Claude" link.

**What it does.** According to its listing, the plugin searches live availability and books independent hotels, apartments and villas directly with the property. Searching and booking both take place through the iQuota MCP server.

**Who receives the payment.** The listing puts this in one sentence: "The traveller pays the property." The hotel, apartment or villa that takes the booking is therefore also the party that is paid.

**Where it is filed.** The marketplace places iQuota Hotels in two categories, Travel and Trips.

**Developer tier.** The plugin carries the tier Verified. In the Claude marketplace, Verified plugins come from developers whose identity Anthropic has verified. For this plugin, that developer is iQuota.

**What is included.** Two items come with the plugin, and their names differ only in capitalization and punctuation:

- Iquota Hotels is a connector, the part that connects to iquota.io.
- iquota-hotels is a component that uses the iQuota tools to search live availability and to book independent hotels, apartments and villas directly with the property. Its description says to use it when a traveller asks to find or book a place to stay.